Suppose an MCP tunnel in Claude Enterprise runs with server certificates that you issue yourself, and you want the setup component to issue them instead, or the reverse. The method is to bring up a second install of the tunnel configured the new way and then take the original install away. Swapping one Helm or Docker Compose install for another like this is how the tunnel's certificate option gets changed.